Chyngyz Dzhumanazarov, co-founder and CEO of the customer support automation platform Kodif, argues that support data describes the entire company. In Anthropic's case study he said: "There's no such thing as customer service data. Customer service data is a mirror reflecting the state of your whole business." He added that Kodif is changing the narrative, so that support is seen as more than a cost center and as "a source of insights and revenue."